Mei runs the servers for a language school. A developer tells her that the video call, which is framed in from another domain, needs "two special headers," but cannot remember their names or values.

The Zoom plugin for Claude, a partner-built plugin in Anthropic's knowledge-work-plugins repository, names them in its "Web SDK Embedding" guide. For cross-origin embedding of a Zoom web SDK (the Meeting SDK or Video SDK) with SharedArrayBuffer, the guide requires these HTTP response headers:

```
Cross-Origin-Opener-Policy: same-origin
Cross-Origin-Embedder-Policy: require-corp
```

The first is abbreviated COOP and the second COEP. They matter because, by the guide's account, SharedArrayBuffer is what 720p sending, virtual backgrounds and gallery view require. Mei's job is to make the server send both headers with exactly these values.